Owen manages a fleet of laptops for a school district's software team. The machines already receive a device-wide MDM policy for Claude Code. To enable work-account login to the LLM gateway, he dropped a new managed settings file onto each laptop, and the sign-in never turned on.

The location is the problem. Claude Code's gateway sign-in settings (v2.1.347 or later) are deployed in one managed settings file or one device-wide MDM policy, and existing setup decides which:

* Where a device-wide MDM policy for Claude Code already exists, the settings go into it, since Claude Code then reads `inferenceIdpOidc` from that policy alone.
* Where a policy helper is in use, the settings go into the MDM policy or managed settings file that names the helper.

Owen moves `inferenceIdpOidc` and the gateway address into the existing MDM policy.